**Why two teammates see different behavior from the same row**

Team lead Ingrid compares notes with a colleague on an older Claude Code install. Both resumed a conversation in a terminal, then opened its stopped row in agent view. Hers was refused, while his opened.

The version explains it. Before Claude Code v2.1.248, only the `already open in another running Claude session` refusal existed. A conversation resumed in a terminal didn't count as open, and opening its row started a second Claude Code process writing to the same conversation.

From v2.1.248 on, a conversation held by a process other than a background session, such as a terminal where you resumed it or a `claude -p` run, produces `Can't open — this session is running in another terminal`. Ingrid can continue in that terminal, or exit that process or let it finish and then try again.